**Where in claude.ai do I add a repo for PR Steward? And is adding one free until I switch Steward on?**

Go to **Organization settings > Claude Ship** (claude.ai/admin-settings/claude-ship). The **Repositories** table there shows every listed repository alongside its **Steward** setting. For a repository that isn't in the table, click **Add**, connect your GitHub account if you're prompted, and pick the repository.

Adding it isn't necessarily free. The act of adding a repository can start Code Review on it, and Code Review is billed. To change that, adjust when reviews run for the repository, or turn Code Review off for it.